API tracing with OpenTelemetry, where the Claude API itself emits spans and sends them to your OTLP endpoint, works with every model. It is available for two APIs, the Messages API and Managed Agents, and both support all models. That availability is identical on the Claude API, Claude Platform on AWS, and Claude Models on Google Cloud (Anthropic managed).